# Porting an EFS runbook from Amazon S3 to Google Cloud Storage

An operations team has a working runbook for customer-owned storage on Amazon S3 and needs a version for Google Cloud Storage. Customer-owned storage is the part of Enterprise Frontier Safeguards (EFS, a beta) that keeps workspace data in a bucket you own. These notes mark what to keep and what to rewrite.

**Keep: bucket and key.** On either provider, you create the bucket and an encryption key in your own cloud account, and the key encrypts the bucket.

**Rewrite: how Anthropic gets in.** The S3 runbook says to create roles, and those roles give Anthropic access. On Google Cloud Storage you create custom roles and also grants to Anthropic's accounts. Access comes from the grants, so the new runbook needs a step for them.

**Do not copy: the CloudTrail check.** The S3 runbook has readers open AWS CloudTrail, where the account's logs show every occasion on which Anthropic assumed one of the customer's roles. That check describes Amazon S3 buckets and stays in the S3 version.

**Keep: the removal warning.** You can take Anthropic's access away on both providers. For Sealed Safety Data (prompts, responses, and model reasoning, encrypted in Anthropic's format), the affected workspace may then have its requests refused until access returns.

**Keep, but relink: the removal procedure.** Each provider has "Stop using your bucket" steps, and they must be followed in order. Point the new runbook at the Google Cloud Storage steps.